# The claude-docs plugin: a briefing

**What it is.** `claude-docs` is a plugin in Anthropic's GitHub repository `anthropics/claude-tag-plugins`. Its job is to connect Claude to Claude Docs. The plugin's README links to a getting-started article for Claude Docs at https://support.claude.com/en/articles/16923645-get-started-with-claude-docs.

**Where it fits.** The `anthropics/claude-tag-plugins` repository holds plugins for @claude that connect the agent to common SaaS (software-as-a-service) services. Each service is its own plugin, which lets a workspace connect exactly the services it uses. Among the repository's other plugins are `asana`, `bigquery`, `datadog`, `grafana` and `hubspot`. In the case of `claude-docs`, the service on the other end of the connection is Claude Docs.

**Which requests it affects.** The plugin concerns requests for a document meant for other people. Anthropic's README for `claude-docs` gives three examples of such a document:

- a spec
- a proposal
- a write-up of a plan

These three are offered as examples of the category. The condition that defines it is the audience: the document is intended for readers other than the person asking.

**What happens to such a request.** With Claude connected through `claude-docs`, a request of this kind goes to Claude Docs. When the doc has been drafted, Claude gives the person who asked a link to it.